**Store a connect token** is a conditional step in correcting a Claude Enterprise MCP tunnel's ID. It's skipped wherever the install's connect token already appears on the correct tunnel's page in claude.ai. Where it doesn't appear, an Owner is asked for a token from that page. An added host waits: it doesn't store a new connect token at this point, and does so only when a later step, during deployment of the correct value, calls for it.